"Grow units sold while holding ACoS under 20%" is an example of a campaign objective, with ACoS as the advertising metric to hold down. A user can state a goal like that in conversation, rather than working in dashboards, and have it converted into Sponsored Products, Sponsored Brands and Sponsored Display campaigns, with continued optimization subject to the user's sign-off. The example and the workflow come from the listing for Adspirer Retail Media Ads, a retail media plugin on the Claude marketplace.